Memory-based privilege retention happens when AI agents cache credentials or keys for context reuse without proper memory segmentation. Anthropic's guide "Zero Trust for AI Agents" explains that, lacking that segmentation, an attacker can prompt the agent to perform actions that the attacker's own credentials would never allow. The agent pulls cached secrets from a prior secure session and executes the request, effectively escalating privileges across session boundaries.